After a team reorganization, Marcus needs a note that his Terraform configuration manages to live in the sales group's collection instead of the support group's. He expects to edit one line and have the note move across.

The note is an `anthropic_beta_memory` resource from the Anthropic Terraform provider, a text document inside a memory store. The line in question is `memory_store_id`, the ID of the memory store in which the memory is created, beginning with `memstore_...`:

```terraform
memory_store_id = anthropic_beta_memory_store.example_beta_memory_store.id
```

This argument cannot be updated in place. When Marcus points it at a different store, Terraform replaces the resource: it destroys the existing memory and creates a new one in the new store. He should expect a destroy and re-create, not a move of the same object.